**Which bioRxiv connector tool answers which question?**

Claude's bioRxiv connector reaches the bioRxiv and medRxiv preprint servers through nine primary tool calls, which query the official bioRxiv/medRxiv RESTful API and the metadata in their PostgreSQL database. The question being asked decides which tool fits.

| Question | Tool |
|---|---|
| What has been posted in a date range, in a subject category or recently? | search_preprints |
| Which subject categories can filter a search? | get_categories |
| Which preprints reached peer-reviewed publication, and when? | search_published_articles |
| What were the publication outcomes for bioRxiv alone? | search_biorxiv_publications |
| Which preprints did a given journal or publisher publish? | search_publisher_articles |
| How are submissions and readership changing across the platform? | get_content_statistics, get_usage_statistics |
| What are the full details of one preprint? | get_preprint |
| What has one funder paid for? | search_by_funder |

For discovery, search_preprints returns DOIs, titles, authors, abstracts and categories. When the right category is unclear, get_categories lists all 27 bioRxiv subject categories, which include neuroscience, genomics and immunology.

The three publication tools are easy to confuse. Choose search_published_articles to study preprint-to-publication timelines, because it returns the preprint DOI, the journal DOI and publication dates. Choose search_biorxiv_publications for simplified tracking, keeping in mind that it excludes medRxiv. Choose search_publisher_articles when the question names a journal or publisher: it filters by DOI prefix, such as 10.1126 for Science, and shows which journals publish from the preprint pool.

The two statistics tools report platform-wide metrics over time: submission volumes, cumulative growth, abstract views, full-text views and PDF downloads.